**How do I switch on sensitivity label blocking for our Claude organization, and who is allowed to do it?**

An Owner of the Claude organization sets it up in claude.ai. The path is Organization settings > Data and privacy > Blocked sensitivity labels, where the Owner connects a Microsoft tenant and adds the Microsoft Purview sensitivity labels that Claude should not read. Whoever makes the connection also needs one of the Microsoft admin roles listed in the Help Center article. The feature is a public beta announced November 18, 2026 and rolling out gradually on Enterprise plans, so the setting may reach some organizations later.